**Q:** I administer our SSH hosts, and we start Claude Code through a launcher. Claude Desktop users who resume get "Resumed sessions need Amazon Bedrock's own address, which isn't set on the host." What do I change?

**A:** Apply whichever fix matches your setup. If the launcher directs requests to a proxy or gateway, change it so that resumed sessions go to Amazon Bedrock's own address.

Also inspect the SSH user's environment on the host for these variables:

```text
AWS_ENDPOINT_URL
AWS_ENDPOINT_URL_BEDROCK
AWS_ENDPOINT_URL_BEDROCK_RUNTIME
```

Unset any of them whose value isn't an Amazon Bedrock endpoint. If neither fix is practical right away, the user can start a new session or resume this one in a terminal on the host.